# Briefing: what four finance executives said about AI and Anthropic

Anthropic's guide "Claude for the financial industry" quotes leaders from AIG, IG Group, Commonwealth Bank of Australia and Moody's. Each statement is the executive's own view, and each stresses a different theme.

**Growth (Peter Zaffino, CEO, AIG).** Zaffino spoke about the future, saying, "Our partnership with Anthropic will fundamentally transform how we approach underwriting at scale." He presented the collaboration as a way to propel growth and to give underwriters tools for better decisions at an accelerated pace, with the aim of serving more clients with greater insight.

**Payback (Olga Pirog, Global Head of Data and AI Transformation, IG Group).** Pirog reported results already in hand. IG Group, she said, reached full return on investment (ROI) within the first three months through productivity improvements, speed-to-market gains and agency cost reductions. She added, "In some use cases, productivity increased by 100%, beyond my wildest expectations."

**Responsible use (Rodrigo Castillo, Chief Technology Officer, Commonwealth Bank of Australia).** Castillo called the strategic partnership with Anthropic foundational both to the bank's success and to its strategy to become a global leader in AI innovation in banking. In his view, Claude's advanced capabilities together with Anthropic's commitment to safety are central to the bank's purpose of harnessing AI responsibly.

**Trust (Rob Fauber, President & Chief Executive Officer, Moody's).** Fauber's statement opened with a general point: "As AI becomes the interface for decisions, trust becomes the standard." He went on to claim that Moody's decision-grade connected intelligence is key to unlocking AI for high-stakes credit and compliance decision-making.